`rendering/claude-artifact.md`, a file in the `k12-lesson-plan-creation` skill of anthropics/k12-teacher-skills, has Claude create a lesson's canvas from the Design type with just the lesson title and write the artboards (one per printed page) afterwards. The canvas is skipped if no document became Design pages. The reply to the creation step gives the Design type's own instructions, which Claude follows from then on for writing the canvas's data and formatting each artboard. Reading and writing that data may need a second tool, which Claude should load before deciding it can't write to the canvas.